A nightly provisioning script attaches Support tools to a Slack support channel. Once its request makes the attachment, the sessions running in that channel are told by Claude Tag that their access changed. The next night, the script sends the identical request and gets back the attachment that already exists. Support tools is a Bundle, meaning a named set of access for Claude, and the returned attachment is its Bundle target. Workspace attachments behave likewise in the Claude Tag API, a beta restricted to Claude Enterprise organizations.